**Do I need to convert SVG to an image, or wrap JSON output in HTML, before attaching it to a Claude hill-climbing eval trace?**

Skip the conversion. The full viewer for `/claude-api hillclimb` handles those kinds itself, based on the `kind` of each `attachments` entry. It draws `image` and `svg` attachments inline, and it places `json` and `text` attachments in a `<pre>` element. All four come with a Hide/Show toggle:

```json
"attachments": [{"kind":"svg","ref":"v2/out/case_3.svg"}, {"kind":"json","ref":"v2/out/case_3.json"}]
```

Files above roughly 2 MB remain download links, and the lite report displays no attachments at all.